A digital comics publisher has a web login page with a Claude button on it. Its reader app opens that page and waits. At present the page finishes by handing a session token to whatever return address the app supplies.

When an app waits on Sign in with Claude (beta) through the developer's own login page, that page must act as the app's OAuth server, as RFC 8252 describes. For the publisher's page, that means:

* It passes the app a single-use code and nothing else.
* It passes the code only by redirecting to a registered URI that the app receives on the device.
* It matches that URI exactly. The one exception is the port of a local URI.
* If an HTTPS URI opens in a browser instead of the app, the server at that URI discards the code and redirects to an error page.